Turning a content calendar into scheduled HubSpot posts takes a separate request for each calendar row, sent to `POST /marketing/v3/social/posts`. Six fields go in: `campaignId`, `channelId`, `content.body` for the caption (limit 2,000 characters), `scheduledAt`, `attachments[].url` for a public link such as a Canva export URL, and `status`. The last of these has only one permitted value:

```
"status": "SCHEDULED"
```

Setting it to `"PUBLISHED"` is ruled out. Claude gets this procedure from the social-content-engine skill in Anthropic's Small Business plugin.